**Q: I compared this quarter with last using the QuickBooks product sales summary and every product came out at zero growth. I suspect that's the tool and not my sales. Is it?**

Your suspicion matches what Anthropic's Small Business plugin documents in its QuickBooks report traps file. `qbo_accounting_get_sales_by_product_summary` ignores the requested dates and always returns year-to-date, so asking for this quarter and last quarter gives the same number twice. Every product's growth rate then computes to exactly zero, and the trend reads as flat no matter what actually happened.

The file calls this worse than a wrong total, because it destroys every comparison built on it. A "top and bottom performers this quarter" section made from the call is silently a year-to-date list.